Keep-alive requests for a 5-minute prompt cache, sent with `max_tokens: 0` every 4 minutes, went missing in two ways in Anthropic's tests with 45-minute pauses. On Claude Fable 5.1, sessions that sent each request only once lost some to rate-limit refusals. On Claude Fable 5.2 the losses were timeouts, with a test client that waited 30 seconds and never retried. The keep-alive cost reported for Claude Fable 5.1 is the mean of six sessions that resent any refused request within two seconds.